**Who can start, list and delete sessions? Claude Models on Google Cloud (Anthropic managed), predefined roles.**

Anyone with one of the three predefined Google Cloud IAM roles can list sessions, while starting and deleting them take Claude User or Claude Admin.

| Action | Route | Permission | Roles |
| --- | --- | --- | --- |
| Start | `POST /v1/sessions` | `sessions.create` | `roles/claude.admin`, `roles/claude.user` |
| List | `GET /v1/sessions` | `sessions.list` | `roles/claude.admin`, `roles/claude.user`, `roles/claude.viewer` |
| Delete | `DELETE /v1/sessions/{session_id}` | `sessions.delete` | `roles/claude.admin`, `roles/claude.user` |

A caller with only `roles/claude.viewer` can see which sessions exist but receives HTTP 403 from Google Cloud on a create or delete request. Roles are granted on the Google Cloud project.